One morning, a news aggregator's scheduled check of Anthropic's access records exits with status `1`. New events fail while older ones pass, and the failing events show no unusual fields.

An outdated `axt-verify`, Anthropic's verifier for the Access Transparency transparency log (beta), produces this pattern. A leaf version is the fixed field set used for log entries. Once the log starts writing a version the release does not rebuild, every event with that version is reported as a verification failure, even events with none of its optional fields. Leaves of versions the release rebuilds verify as before.

The developer runs `axt-verify version`; leaf version `0x02` needs `v0.2.0` or later. If the release is behind, running one that rebuilds the version on the same `--state` file clears the failures. The append-only check continues from where the last run ended.